**How do I get fast mode for Claude Fable 5.2 in Microsoft Foundry? And what about our other deployments?**

In Claude in Microsoft Foundry, fast mode is available for deployments hosted on Anthropic and has its own model ID. Remove `speed: "fast"` and send requests to a `claude-fable-5-2-fast` deployment.

Elsewhere, keep `speed: "fast"` in Messages API requests only on platforms or hosting options where fast mode is listed as available for Claude Fable 5.2, such as the Claude API. Re-baseline cost there against the fast mode prices. Remove the setting on every other platform or hosting option, and in Claude Managed Agents.

The `fast-mode-2026-02-01` beta header isn't needed. Claude API requests that still send it keep working.